**Q: I left `check_jti` at its default on my Claude API federation issuer, so every token from that provider can only be exchanged once, right?**

Not every token. On a federation issuer (an OIDC provider that your organization trusts for workload identity federation, created with the beta endpoint `POST /v1/organizations/federation_issuers`), `check_jti` sets whether the jwt-bearer exchange enforces JTI single-use, which is replay protection. It defaults to true, so enforcement is on in your case.

The catch is that the check applies only to assertions that carry a `jti` claim. Tokens without one are accepted with no single-use enforcement, even when `check_jti` is true. If you depend on replay protection, check that your provider's tokens include `jti`.